An Agent SDK application that wants to detect when a Claude Code auto mode session isn't eligible for uncharged classifier requests can watch the message stream, where `stream-json` output delivers the notice as a `system` warning message. For a `-p` run, check stderr for the same text. The text may be absent even when the condition holds, because Claude Code can skip it on a machine for 24 hours after a gateway-naming notice was acknowledged there.